Claude Managed Agents self-hosted sandboxes run tools inside a container that the operator supplies, and some protections are beyond Anthropic's reach there. Anthropic cannot verify your image or your supply chain. It cannot sandbox tool execution inside your container. It also cannot enforce retention once tool output has reached your infrastructure. These limits apply to environments created with `config.type: "self_hosted"`, as opposed to `cloud` environments, where Anthropic runs the container.